**Validating a server's auth flows without Claude**

A developer building an MCP (Model Context Protocol) server for Claude may want to confirm that its authentication flows work before involving Claude at all. That validation can be done separately from claude.ai, Claude Desktop, Claude Code, and the other Claude surfaces. The tool for checking auth flows outside Claude is the MCP Inspector, and using it belongs among the steps of testing a Claude connector.